**Runbook: resuming an interrupted bucket registration in Python**

Use this runbook when the job that registers our Amazon S3 bucket for customer-owned storage stops partway. Customer-owned storage belongs to Enterprise Frontier Safeguards (EFS, in beta), and the job creates an External Storage, Anthropic's record of the bucket, through the Claude Admin API:

```python
import anthropic

client = anthropic.Anthropic()

storage = client.beta.organization.external_storage.create(
    display_name="Claude retention",
    provider_config={
        "type": "aws",
        "account_id": "111122223333",
        "bucket_name": "acme-claude-retention",
        "region": "us-east-1",
    },
)

print(f"id: {storage.id}")
print(f"status: {storage.status.type}")
```

Open the job's log and match it to one of these cases.

**The log shows both printed lines.** Registration worked. The API returned an `external_storage` object with `status.type` equal to `pending_configuration` and a `setup_template_version` of `null`. Copy the `id`, recognizable by its `estrg_` prefix, into the ticket, because the remaining setup steps use it. Don't run the job again.

**The log shows a 401 error.** The `org:admin` access token that authenticates the job is short-lived. Get a new token, set it as `ANTHROPIC_AUTH_TOKEN`, and run the job again.

**A rerun is refused because the bucket is already registered.** An earlier request registered it, and Anthropic doesn't accept the same bucket twice. Further retries won't return the lost `id`. List the organization's External Storage instead:

```
GET /v1/organizations/external_storage
```

Find the record for `acme-claude-retention` in the results, and continue the setup with that record's `id`.